A fitness studio's instructors run coaching sessions through a custom Windows app, and they ask for a menu that decides who may question the meeting AI. Renata is building it and has to know who can use such a menu.

Changing the settings of AI Query, the AI Companion question feature in the Zoom Meeting SDK for Windows, is host-only. The partner-built Zoom plugin's AI Companion example therefore asks first with `CanChangeQuerySetting(canChange)` on the `IMeetingAICompanionQueryHelper`. Only if the call returns `SDKERR_SUCCESS` and `canChange` is true does it call `ChangeQuerySettings()` to set who can ask. `GetSelectedQuerySetting()` returns the current `MeetingAICompanionQuerySettingOptions` value.

```cpp
bool canChange = false;
SDKError err = queryHelper->CanChangeQuerySetting(canChange);
if (err == SDKERR_SUCCESS && canChange) {
    queryHelper->ChangeQuerySettings(
        MeetingAICompanionQuerySettingOptions_WhenParticipantsJoin);

    MeetingAICompanionQuerySettingOptions currentSetting =
        queryHelper->GetSelectedQuerySetting();
}
```

The option set here lets participants ask about discussions since they joined.